**Q: When Qonto evaluated models for its banking agents, what counted as good performance? Benchmarks are one thing, but I'd like to know what the team actually cared about.**

Qonto defined performance as how well a model does the agents' actual jobs. That meant three things: pulling accurate answers out of a customer's transaction data, calling Qonto's systems to prepare a transfer or draft an invoice, and responding fast enough for an in-app conversation. According to Anthropic's case study on Qonto, Claude also stood out for how well it integrates with Amazon Bedrock, the service through which Qonto accesses it, from structured outputs and prompt caching to quota management. The agents' complex missions ran on Claude Opus 4.5 and Sonnet.